Being read-only does not exempt a Claude API request from the sandbox restrictions in Claude Managed Agents (beta). Fetching an agent, session, environment, deployment, vault, vault credential, memory store, memory or memory version yields 403, and so does archiving a vault or vault credential, when two conditions hold. The request comes from a `limited` cloud sandbox, and its key is owned by another organization than the session's. The rollout is staged and begins December 14, 2026.